**Q: I assumed Capitec only uses Claude for coding. Is that right?**

No. Anthropic's case study on the South African bank describes adoption across the whole business. HR, marketing and the rest of head office use Claude Enterprise. Developers work in Claude Code, the coding agent, and they access it through Claude Enterprise. Capitec's own servers take a different route and reach Claude through Amazon Bedrock. That Bedrock path includes the agents that act when a client calls the bank. In short, people at Capitec use Claude through Claude Enterprise, while the bank's servers use it through Amazon Bedrock.